A maintainer of her company's add-on catalog checks every change by eye before merging, and mistakes still slip through. She wants her Go-based CI step to run a real check. Some weeks the catalog arrives as an archive, and other weeks it sits in a repository.

The Anthropic Go SDK validates a plugin marketplace in either form through `client.Organization.PluginMarketplaces`. `ValidateArchive` sends POST /v1/organizations/plugin_marketplaces/validate_archive, and `ValidateRepository` sends POST /v1/organizations/plugin_marketplaces/validate_repository.

```go
// archiveBody is an anthropic.OrganizationPluginMarketplaceValidateArchiveParams
report, err := client.Organization.PluginMarketplaces.ValidateArchive(ctx, archiveBody)

// repoBody is an anthropic.OrganizationPluginMarketplaceValidateRepositoryParams
report, err = client.Organization.PluginMarketplaces.ValidateRepository(ctx, repoBody)
```

Neither method takes a marketplace ID argument, only the context and a body. Both return `*anthropic.PluginMarketplaceValidationReport`, so the same code can handle the report from either call.